**Which Anthropic CDN domains do Claude Desktop and claude.ai pull from?**

Two entries to know are `assets-proxy.anthropic.com` and `*.claudeusercontent.com`. Claude Desktop and claude.ai in a browser load their application code and user content from Anthropic CDN (content delivery network) hosts, and these two are among them. The `*.claudeusercontent.com` entry stands for the origins that serve artifacts in those apps. Don't read the pair as the complete list: the CDN hosts include these two, and the network access requirements for Claude Desktop are the place to check when you build the full allowlist. Permitting `claude.ai` alone isn't enough, because blocking the CDN hosts can keep either app from loading.